A graduate student in human genetics has found a variant that interests her and wants to see how it connects to diseases, to the studies that reported it, and to any existing drugs. She would rather not stitch together a separate database for each question.

The Open Targets Platform gathers these kinds of records together. As its Claude marketplace listing describes, besides scoring target-disease associations, the platform integrates relevant annotation information about targets, diseases/phenotypes, drugs, variants, GWAS and molecular QTL studies, and credible sets. It also includes the most relevant relationships among these entities, which suits a question that starts at a variant and moves outward to other record types. The Open Targets connector, an MCP available in the Claude marketplace, gives Claude an interface and instructions to access and interpret this data.